**Before and after: a Cowork workflow moves from laptops to the cloud**

A Claude Enterprise team shifts its weekly Cowork job off staff laptops and into the cloud. In the Compliance API, the sessions move from the local session endpoints, which return Cowork sessions that users run on their machines under their Claude Enterprise account, to the remote session endpoints, which return cloud Cowork sessions along with Claude Tag sessions started in Slack and sessions in the new projects experience.

**What stays the same**

- The existing Compliance Access Key with `read:compliance_user_data` reads both families, and both serve Claude Enterprise content only.
- Each `tool_use` input and each `text` entry in a `tool_result` is truncated to 10,000 bytes by default, with up to about 1 MiB each on request.
- File names and the text of files arrive through tool-call inputs and outputs. Raw file bytes are never returned.

**What changes**

| | Before (local) | After (remote) |
| --- | --- | --- |
| Image, PDF, or other non-text block | Placeholder `text` block such as `[image content not shown]`, with `truncated` set to `true` | Omitted |
| Skill content | Present when the client sends it as message content, not distinguished from other user text | Present in the transcript |
| Metadata fields | Owner (`user.id` and email address), organization, workspace, `product_surface`, `created_at`, `updated_at` | Owner, organization, status, timestamps, `product_surface`, `scheduled_task_id` |
| `status` | Absent | Present |
| Metadata comes from | List and retrieve endpoints | List endpoint |

Any script that counts placeholder blocks to detect attached images will count none after the move, because remote transcripts drop those blocks.